How much should be budgeted for fetching the data behind a Claude Code dashboard? Nothing for the calls themselves. Backfilling a month of history takes at least one request per day, and more when `has_more` is `true` and further pages follow, yet none of those requests carries a charge. Calls to the Claude Code Analytics API, the Admin API endpoint for daily Claude Code usage metrics, are free.